After two hours of working out a database migration plan with Claude Code, Tomás needs his manager and two teammates to read it. His habit has been to copy terminal output into a blank document and repair the formatting by hand.

With the Claude Docs connector connected, he can skip the copying. Claude Docs comes into Claude Code as a claude.ai connector, listed in `/mcp` as `claude.ai Claude Docs`. While it is connected, a request for a document meant for other people goes to Claude Docs instead of an artifact page, which is the live web page Claude Code can otherwise publish to claude.ai. Specs, proposals and write-ups of a plan from the session all count. Tomás types:

```text
write this plan up as a doc for the team
```

Claude drafts the document and then gives him its link.